The Specter plugin for Claude, a company discovery and research plugin in the Claude marketplace, includes three lookup tools, one each for companies, investors and people. Its tool list also contains a tool named for a person's email and one named for entity memberships:

```
find_company
find_investor
find_person
get_person_email
get_entity_memberships
```

All five appear among the tools on Specter's marketplace listing.